# Design Note: How Trace Context Reaches the Claude API from TypeScript

Linking Claude API spans to an application's OpenTelemetry trace depends on HTTP headers. A propagator is the OpenTelemetry component that writes trace context into those headers. Who invokes it depends on how the request is sent.

## With the Anthropic TypeScript SDK

The SDK uses the globally registered propagator to send `traceparent` and `baggage`. A `TracerProvider` from `@opentelemetry/sdk-trace` leaves that registration to you. To cover both headers, combine two propagators in a `CompositePropagator`:

```typescript
import { propagation } from "@opentelemetry/api";
import {
  CompositePropagator,
  W3CBaggagePropagator,
  W3CTraceContextPropagator,
} from "@opentelemetry/core";

propagation.setGlobalPropagator(
  new CompositePropagator({
    propagators: [new W3CTraceContextPropagator(), new W3CBaggagePropagator()],
  }),
);
```

The application then makes SDK calls within an active span. The usual pattern gets a tracer with `trace.getTracer("my-service")` (`trace` is from `@opentelemetry/api`), opens a span with `tracer.startActiveSpan`, and closes it in a `finally` block. Below, `client` is an `Anthropic` client, `session` is an existing session, and the method is a beta one:

```typescript
const tracer = trace.getTracer("my-service");
await tracer.startActiveSpan("summarize_issues", async (span) => {
  try {
    await client.beta.sessions.events.send(session.id, {
      events: [{ type: "user.message", content: [{ type: "text", text: "Summarize the open issues" }] }],
    });
  } finally {
    span.end();
  }
});
```

## Without the SDK

For raw HTTP or another client, the application writes the context into its own `headers` object before sending:

```typescript
new W3CTraceContextPropagator().inject(context.active(), headers, defaultTextMapSetter);
```

`context.active()` supplies the current context, including the active span. This line relies on `@opentelemetry/core` and `@opentelemetry/api`.